# Workspace rate-limit overrides in the Claude API

An organization on the Claude API has rate limits, and a workspace within it can carry its own overrides of them. An override is a workspace-level value for one limiter type, such as `input_tokens_per_minute`. Overrides are managed with Set Workspace Rate Limits, an endpoint in the beta organization API:

```
POST /v1/organizations/workspaces/{workspace_id}/rate_limits/{rate_limit_id}
```

Each call addresses one rate-limit group in one workspace, and it can set overrides, clear them, or do both. Two string path parameters identify the target. `workspace_id` is the ID of the workspace. `rate_limit_id` is the `id` of the organization's rate-limit entry that the overrides apply to.

Three properties govern how the endpoint behaves.

**It is a partial update.** The body lists limiter types in a `limits` array, and only those types change. A type left out of the array keeps whatever value it had before the call, so an administrator who adjusts one limiter does not have to resend the others.

**It cannot lift a workspace past the organization's limit.** A value higher than the organization's own limit is stored, but the organization limit continues to apply. The lower of the two numbers is the one enforced. If an organization's limit is 100,000 and a workspace override is set to 150,000, the workspace record holds 150,000 while requests are held to 100,000.

**Its effect can lag behind the call.** Changes take effect within about an hour. A successful response shows the entry with the request applied, but traffic may not reflect the new value until that period has passed.